**Code review: packaging a local MCP server for Claude Desktop**

The change under review converts an existing Model Context Protocol (MCP) server into a desktop extension, the .mcpb package that Claude Desktop installs. The author plans to send the file to five teammates.

**Packaging.** The change adds `manifest.json` with the required metadata to the server's directory and builds the package with this command:

```
mcpb pack
```

Those are the two conversion steps, so this part is approved.

**API key field, change requested.** The manifest asks the user for an API key but does not mark that field as sensitive. Add this to the field:

```
"sensitive": true
```

With the flag present, Claude Desktop automatically encrypts the value in the operating system's secure storage. That storage is Credential Manager on Windows, Keychain on macOS, and the distro's keychain manager on Linux.

**Release notes, change requested.** The draft tells teammates that updates arrive automatically. Automatic updates are the default for extensions from the official directory. Sharing a .mcpb file directly is allowed, but recipients must install each updated file by hand. Correct the sentence. If wider distribution is wanted later, submit the extension to the official directory.

**Setup instructions, suggestion.** Add a paragraph for teammates whose extension looks installed while its tools are unavailable. They should restart Claude Desktop to refresh the extension registry, open the extension in Settings > Extensions, complete every required field, and recheck the API key. Any configured file path has to lead to an existing directory that they can access.